**We shipped a better description for one tool. Can conversations already in progress pick it up, or does that cost us Claude's thinking?**

Swapping the text in `tools` causes `tool_schema_changed`, a preserved-thinking break on the Claude API in which a tool keeps its name but its description or schema differs. The same break comes from a date, refreshed token, live listing or version embedded in a description. Freeze each definition for the conversation, store it, and replay it exactly as sent.

To deliver the improved text mid-conversation, you have two routes. Under the `inline-tools-2026-09-15` beta, append a `tool_addition` that carries the new definition. Without that beta, no append-only form expresses a same-name change, so the changed text has to be offered under a new tool name.